**Design Note: How Pins and Sections Carry From the Computer to Claude for iOS**

Claude's new look, a beta layout for the web and Claude Desktop on Free, Pro, Max, and Ultra plans (not Team or Enterprise), gives users two ways to arrange the sidebar. Pins keep items under Pinned at the top. Sections collect chats, artifacts, projects, and apps beneath headings the user chooses.

On a computer, a chat is pinned by hovering over it, clicking "···," and selecting "Pin." A connector app is pinned by hovering over Library, clicking "+," and selecting "Pin to sidebar"; that "+" is missing on some Free accounts, and health and banking apps can't yet be pinned. Items reach a section by dragging, or through "Move to section" in their "···" menu.

For people who have the new look, the side menu in Claude for iOS on iPhone and iPad may show those pins and sections in the same order. It needs iOS 26 or later and the latest version of the app, and it is rolling out gradually. The mirror has several differences:

| Item | In the iOS side menu |
|---|---|
| Pinned connector apps | Don't appear |
| Apps in sections | Don't appear in sections |
| Projects added to a section | Appear with pins |
| Older project that you unpin | May need unpinning on the web too |

Rearranging on iOS works by touch: touching and holding an item moves it up, down, or into a section. Older chats open through "View all" or "Show more." Switching back to the old look on a computer turns this menu off.